**Q: `/claude-api hillclimb` only tunes system prompts, right?**

No, its reach is wider than prompts. The single-agent-loop skill in Anthropic's single-agent-loop-kit repository says that `/claude-api hillclimb` tunes a prompt, a skill or a tool description, and that it does the tuning against an eval, a set of tasks used to score the system. All three targets come up in the skill's work, since folding a subagent means turning it into a skill and tools in the main agent. The skill's steps hand off to `/claude-api hillclimb` where it does the job better than the skill's own step files.